The Token Counting API, one of the APIs within the Claude API, counts the tokens in a message before that message is sent to Claude. Its endpoint sits under the Messages path:

```
POST /v1/messages/count_tokens
```

The count serves two purposes: managing costs and managing rate limits. Because the number arrives ahead of sending, an application can check the size of a message first and then decide what to do with it.